Setting a value of 10 does not restrict a Claude usage report to ten rows when the Python SDK is doing the fetching. As the loop consumes results, the SDK requests the next page by itself, so the `limit` argument only decides page size.

```python
client = anthropic.Anthropic()

rows = client.beta.organization.analytics.usage.list(
    starting_at="2026-09-01T00:00:00Z",
    ending_at="2026-09-08T00:00:00Z",
    time_bucket_width="1d",
    group_by=["model"],
    limit=10,
)

for row in rows:  # continues across pages
    print(row.usage.total_tokens)
```

No header code appears here because the SDK, like the `ant` CLI, supplies `anthropic-beta` and `anthropic-version` for the beta Usage and Cost Analytics API.